Exit codes other than 0 and 2 usually don't stop anything when a Claude Code hook returns them. If the hook, a user-defined command run at a lifecycle event, exits with such a code and prints no valid JSON output, the action proceeds on most events. The exception is a hook whose failure blocks the action, for example one with `onFailure` set to `"block"`. Some events, `WorktreeCreate` among them, follow exit code rules of their own.